**Q: I wait for the echo of every `user.interrupt` before re-enabling the Stop button in my Claude Managed Agents app. Is an echo guaranteed?**

Not in every case. Normally the interrupt shows up on the session's event stream twice: first queued, with `processed_at` set to `null`, and then processed, with a timestamp in that field.

The exception is a session that is paused at its budget. A `user.interrupt` sent in that state is accepted and ignored, and it never appears on the stream, in either form. A button that waits for the echo would stay disabled indefinitely, so don't make it depend on the echo when the session is paused at its budget.